Priya leads a small backend team whose written material is a mess: the project intro is vague, the on-call steps are half finished, and new hires get no guide at all. She wants help with all of this writing from one place.

The `documentation` skill in Anthropic's Engineering plugin addresses that need. Its purpose is to write and maintain clear, maintainable technical documentation for different audiences and purposes. The skill is defined in the file engineering/skills/documentation/SKILL.md in the GitHub repository anthropics/knowledge-work-plugins. The plugin is primarily designed for Cowork, Anthropic's agentic desktop application, and it also works in Claude Code. Priya gets the skill by installing the plugin:

```bash
claude plugin marketplace add anthropics/knowledge-work-plugins
claude plugin install engineering@knowledge-work-plugins
```